**Does a "close enough" Entra issuer URL work? I left `/v2.0` off the end when setting up Claude API federation, figuring the tenant ID is what counts.**

It doesn't work. In Workload Identity Federation, the federation issuer is the Anthropic record that describes who signs your tokens, and its `issuer_url` has to be identical to the token's `iss` claim. Any difference makes the exchange fail. A v2.0 token from Microsoft Entra ID includes the suffix that you dropped:

```json
{
  "name": "azure-prod-tenant",
  "issuer_url": "https://login.microsoftonline.com/<TENANT_ID>/v2.0",
  "jwks": { "type": "discovery" },
  "max_jwt_lifetime_seconds": 7500
}
```

The `7500` lifetime shown is the wizard's value for the AKS Entra Workload Identity path. Decode one of your tokens and copy `iss` from it. If its `ver` claim reads `1.0`, the issuer is `https://sts.windows.net/<TENANT_ID>/` instead.